**Comparison: Technical and Business Uses of Claude at JPMorganChase**

Anthropic's article of November 9, 2026 reported two broad kinds of use at JPMorganChase, one among technical staff and one among the people closest to the business. The table sorts the reported work by group.

| Group | Side | Work reported by Anthropic |
|---|---|---|
| Engineers | Technical | Building their own agents, including pull request review and self-healing agents, and sharing what works |
| Infrastructure and operations teams | Technical | Claude Code for monitoring, alerting and root cause analysis |
| Product teams | Business | Turning requirements directly into engineering backlogs |
| Other teams | Business | Claude Code for risk and controls assessments and for program planning |

On the technical side, the work centers on systems and code. Alongside the agent building, Anthropic said that teams were modernizing legacy systems. A pull request is a proposed code change, so a pull request review agent is one that reviews such proposals.

The business side deals with what surrounds the code. A backlog is the list of work waiting for engineers, and product teams were producing those lists straight from requirements. Anthropic said that knowledge work was already underway at the firm, and it pointed out that much of the product development lifecycle happens outside the code. It named four such activities: research, requirements, design and planning.

Claude Code appears on both sides of the comparison. Operations staff used it to watch systems and trace faults, while other teams used the same product for assessments and program plans.